When a permission decision is reached on an Edit, Write or NotebookEdit call in Claude Code, including one settled automatically by a hook, a rule or a permission mode, an OpenTelemetry counter goes up. The tally is not a full record of refusals, since a `Read` or `Edit` deny rule that blocks an Edit or Write call usually leaves it unchanged. The counter is exported as `claude_code.code_edit_tool.decision`.